A credential of type `wag` ties an MCP server URL to workload authorization grants (beta) in self-hosted Claude Managed Agents. Its `auth` object looks like this:

```json
{
  "type": "wag",
  "mcp_server_url": "https://mcp.example.com/tickets",
  "scope": "tickets:read"
}
```

Restoring the deployment during a rollback can remove such a credential. Its loss doesn't end traffic to that MCP server. Sessions go on calling it, using another credential or sending none.